**Manufact plugin: organization tools**

The Manufact plugin in the Claude marketplace, which deploys, monitors and manages MCP (Model Context Protocol) servers and MCP Apps in the Manufact cloud, includes five tools about organizations:

- `list_organizations`
- `get_organization_stats`
- `invite_org_member`
- `list_org_invitations`
- `cancel_org_invitation`

The first two names spell out "organization", while the three invitation tools shorten the word to "org".